Two testers at a language school are trying to meet in the same live class built on Zoom's Video SDK, and it is not working. The developer helping them over chat wants to know which values to ask each of them to paste.

The Zoom plugin for Claude answers with the second step of its Video SDK triage intake, "Session Basics (Copy/Paste)". It collects four items:

- `topic` / `sessionName`
- `userName`
- `password` / `sessionPasscode`, if one is used
- the SDK version, plus the UI Toolkit version if applicable

The first item carries a condition: the `topic` / `sessionName` must match exactly across everyone joining the session. With both testers' values pasted side by side, the developer can compare the two names character by character.